**Q: Users in our third-party Claude Desktop deployment are suddenly seeing a prompt to import earlier sessions. We never asked for a banner. Can I hide it?**

You can. Set `claudeAiImport.bannerBehavior` to `off`.

The prompt appeared because Claude Desktop v18.57950.1 (2026-12-08) changed its default for third-party (3P) deployments. The import prompt shows by default when two conditions hold: `claudeAiImport.enabled` is on, and Claude finds earlier sessions on the device. That explains why you might hear about it from some users and not others, since the second condition depends on each device.